An old token or key can linger in the `.env` of a Docker Compose deployment, so some replacements for a compromised Claude Enterprise MCP tunnel must start in a new directory. The same tunnels need a fresh `values.yaml` on Helm, because values and images from the research preview's chart 2 are refused by chart 3. The sign that this new-files rule applies is the old tunnel's banner, which said "This is a beta tunnel."